**Q: Our tutoring sessions on Claude Sonnet 5.5 get long, and we lean on prompt caching. How can a hard question get more effort without losing the cache?**

Use a per-message effort change together with adaptive thinking. Claude Sonnet 5.5 accepts a per-message `output_config`, which sets a new effort level through a `system` message in `messages` and preserves the prompt cache. It is available on supported platforms, so confirm that yours is one of them.

The thinking mode matters. Adaptive thinking, the model's default, allows a different level on each turn. With `thinking: {"type": "between_tools"}`, a per-message `output_config.effort` at a different level returns a 400 error. Changing the top-level `output_config.effort` on the next request also changes the level, but it can invalidate all or part of the cache.